The `aws` extra of the Anthropic Python SDK adds support for Claude Platform on AWS. An extra is an optional add-on named in brackets in the pip command. Amazon Bedrock is a separate integration, and its support comes from a different extra called `bedrock`.

```bash
# Claude Platform on AWS
pip install "anthropic[aws]"

# Amazon Bedrock
pip install "anthropic[bedrock]"
```